Administrators who run SSH hosts for Claude Desktop were given three values to note on 2027-01-05. Sessions used launcher contract 1, plugin commands used launcher contract 2, and the helper carried the version `b1ed95ffed62b0c8bc4407649cafdd5df48a5df8`. These were the SSH host launcher contracts and the SSH helper version listed for Claude Desktop v20.24353.0.